"Where do I configure the summarizer?" wonders the developer of an organic-chemistry tutor, who has been hunting for the place to pick which model and thinking setup will condense a student's long session.

The answer is the request being sent. In on-demand compaction, a beta feature of the Claude API, the application adds `"compaction": {"type": "summarize"}` to a request, and the summarization call takes four things from that same request: its model, its system prompt, its tools and its thinking settings. A request that names `claude-opus-5-6` is therefore summarized by `claude-opus-5-6`, under the tutor's system prompt.

The system prompt and tools should match the rest of the conversation, and the model must be one that supports the feature. Any thinking counts toward the request's `max_tokens`. The `compact-2026-09-04` beta header is required.